Inspecting only a chosen fraction of requests is one way for a Claude Enterprise organization to introduce Inference hooks at its own pace, and the control for it is the rollout percentage. Another way is to let the AI security server, the HTTPS service that allows or denies governed prompts, return verdicts on live traffic while those verdicts are merely observed. Because nothing is done with them, no user has to be blocked on the first day. That option is called shadow mode.